Being a listed committer or maintainer on CPython, Kubernetes, the Linux kernel, Django or Rails places a developer on a recognized foundation or language project. The same holds for the Rust team, the Node.js TSC, an Apache PMC, CNCF, or a comparable project. Anthropic calls people with this standing core contributors and invites them to apply for 6 months of free Claude Max 20x through the Claude for Open Source Program.